**Worked example: two ways to start `model-update`**

An equity research analyst keeps a financial model for each company she covers and has installed the equity-research vertical plugin from Anthropic's anthropics/financial-services repository on GitHub. One of her companies has just reported earnings, so she turns to the plugin's `model-update` slash command, whose description is "Update a financial model with new data". The command's argument hint is `[company ticker]`, which tells her that she can add the company's trading symbol after the command name.

*Case one: she includes the ticker.* The command's instruction for this situation is brief: "If a ticker is provided, use it." Claude is directed to take that ticker as given.

*Case two: she runs the command with nothing after it.* Here the file says, "Otherwise ask the user which model to update and what changed." Claude is directed to put both questions to her. She might answer by naming the company's model and explaining that new earnings came out.

In either case the underlying task is the same. The command tells Claude to load the `model-update` skill and to plug the new information into the model. Three types of input are named: new earnings, guidance, and revised assumptions. Her earnings release fits the first type. A change in the company's guidance would fit the second, and a revision to the assumptions in her model would fit the third.

Checking the updated model remains her job. According to the repository's README, every output is staged for human sign-off, the agents do not make investment recommendations, and users are responsible for verifying outputs.